`client.messages.batches.create(requests=[...])` submits a batch to the Claude Batch API from the Anthropic Python SDK. Each entry in `requests` has a `custom_id` that identifies it, such as a claim ID, and a `params` object containing the message parameters, including `model`. In this example `SONNET` holds a Sonnet model ID and `casefile(c)` returns the prompt text for one claim.

```python
batch = client.messages.batches.create(
    requests=[
        {
            "custom_id": c["id"],
            "params": {
                "model": SONNET,
                "max_tokens": 16_000,
                "messages": [{"role": "user", "content": casefile(c)}],
            },
        }
        for c in EVAL_CLAIMS
    ]
)
```